**Q: When I download my data from Claude, does the monthly recap come with it?**

Yes. The monthly recap is the summary on Claude's Reflect page that describes the topics you worked on and when you used Claude, and your saved recaps are part of your Claude data export. There are two groups of exceptions. Recaps that you deleted are left out. So are certain recaps that the app hides, such as one that a newer recap for the same months replaced, or one built from a chat, session, or task that has since been deleted. That last kind can sometimes stay stored for longer and show up in an export until it's removed. Recaps are available on Free, Pro, Max, and Ultra plans, but not on Team or Enterprise plans.